The receivables total in a software reseller's main ledger is higher than the customer-by-customer report, and Ahmed, the accounting supervisor, has an afternoon to find out why. He needs a short list of places to look.

Anthropic's finance plugin, in the anthropics/knowledge-work-plugins repository, has a reconciliation skill that names five common causes of differences between a general ledger (GL) control account and its subledger, the detailed record behind it. Manual journal entries may have been posted to the control account but not reflected in the subledger. Subledger transactions may not yet have been interfaced to the GL. Batch posting can create timing differences. A reclassification entry may have been made in the GL without a subledger adjustment. Finally, there may be system interface errors or failed postings. Ahmed can check each in turn, for example by listing manual entries on the control account and reviewing failed postings.